**`workspace:developer`, the default federation scope**

`workspace:developer` is the default scope for Workload Identity Federation, and it is the scope to use when obtaining an access token for a cURL call to the Claude Managed Agents (beta) sessions API. First, set up federation with that scope. Second, exchange your workload's identity token for an access token. A cURL command can read the result from `ANTHROPIC_AUTH_TOKEN`. Set that variable only in the shell running cURL, since it takes precedence over federation settings.